**Q: For Zoom RTMS on webinars, I assume I swap out the meeting scopes for webinar ones?**

No, the webinar scopes go on top of the meeting scopes. The RTMS webhooks reference in the partner-built Zoom plugin (anthropics/knowledge-work-plugins) says to add them "in addition to meeting scopes". A scope is an OAuth permission for one kind of data, and webinars have four:

- `webinar:read:webinar_audio` for webinar audio
- `webinar:read:webinar_video` for webinar video
- `webinar:read:webinar_transcript` for webinar transcripts
- `webinar:read:webinar_chat` for webinar chat messages

Keep the meeting set in place as well: `meeting:read:meeting_audio`, `meeting:read:meeting_video`, `meeting:read:meeting_transcript` and `meeting:read:meeting_chat`.